**Our team does most of its work in Microsoft Teams, and a colleague told me Claude Tag started out as a Slack thing. Is that right, and is there any word on it reaching Teams?**

Your colleague has it right: Slack is where Claude Tag first launched. Anthropic has since announced that Claude Tag is coming to Microsoft Teams as well. The announcement appeared on a claude.com waitlist page for the Teams version, headed "Claude Tag is coming to Microsoft Teams." That wording describes Teams support as upcoming at the time of the announcement, so Slack was the launch platform and Microsoft Teams was the announced addition.